Joining a Zoom Video SDK session is not possible without a token, and the developer produces that token from two credentials: the SDK key and the SDK secret. The Zoom plugin's Session Join Pattern guide for Linux, in Anthropic's knowledge-work-plugins repository, marks this requirement as critical and supplies generator code in both Python and Node.js. The token in question is a JWT, short for JSON Web Token.